One stretch of reasoning can appear on a Claude API bill in two forms. On Claude Opus 4.5, for example, thinking written in the first turn is billed once as output tokens, and each later request that carries it is billed for it as input tokens while it occupies part of the context window. This is how things work on models that keep previous thinking blocks, which is the default for Claude Opus 4.5.